**Checking my understanding of the price/volume method in the variance-analysis skill of Anthropic's finance plugin: volume effect plus price effect ties out to the total only if mix is already inside those terms?**

That is how the skill states it. Total variance is actual minus budget, or actual minus prior. The mix effect is either the residual, meaning the interaction term, or it is allocated proportionally. The tie-out check carries the condition you describe:

```
Total Variance = Actual - Budget (or Prior)
Mix Effect     = Residual (interaction term), or allocated proportionally

Verification:  Volume Effect + Price Effect = Total Variance
               (when mix is embedded in the price/volume terms)
```

For showing mix separately, the skill also provides a three-way decomposition. It advises review by qualified financial professionals before any analysis is used in reporting.